**Share or publish: which one for my Claude plugin?**

*We're on Enterprise. Aren't these two names for the same thing? I want three teammates to have my plugin now and maybe the entire company later.*

They differ in reach and in approval. Sharing gets the plugin only to the people you name, and nobody has to approve it, so **Share** suits your three teammates. Publishing, through **Publish to org**, can reach the whole organization, which is what you'd use later. If an Owner has set your organization's **Publishing** setting to **Requires review**, a published plugin waits for an Owner's approval first. Both options exist on Claude Team and Enterprise plans.